**Transfer approaches the MCP File Uploads Working Group may evaluate**

The Model Context Protocol (MCP) File Uploads Working Group is allowed to evaluate approaches such as streaming, chunked transfer and presigned upload URLs during its design work. Its charter neither requires nor forbids putting them in the initial SEP, the group's first specification proposal. Whether any of them lands there or in a follow-up proposal is left for the working group to decide.